**Managing long conversations from the command line**

Someone working with the Claude API through the Claude Platform CLI may want a long conversation compacted. The SDK-based route, beta client-side compaction with settings such as a summary model or custom summary prompt, is unavailable there because it depends on a `tool_runner` helper that the CLI does not include. The option that works without any integration in an SDK, running instead on Anthropic's servers, is server-side compaction.